Before a Claude Enterprise member can share a skill with a group (a beta feature as of August 13, 2026), up to three conditions must be met. An admin chooses who can share with that group under Organization settings > Groups. Where the organization uses custom roles, the member's role has to permit the sharing too. The admin must also go to Organization settings > Plugins & skills and turn on "Share with groups."